**Do beta features in the Claude C# SDK go through the normal Messages call?**

*My app already calls `client.Messages.Create`. I want a feature that needs an `anthropic-beta` header, and I figured I could keep the same call and types. Correct?*

No, both the call and the namespace change. In the Anthropic C# SDK, a beta feature, meaning anything behind an `anthropic-beta` header, uses the beta client path and the beta types:

| | Non-beta | Beta |
|---|---|---|
| Call | `client.Messages.Create` | `client.Beta.Messages.Create` |
| Namespace | `Anthropic.Models.Messages` | `Anthropic.Models.Beta.Messages` |

The request keeps the same overall shape: you still build a `MessageCreateParams` with `Model`, `MaxTokens` and `Messages`. Watch the import, though, because both namespaces define a type called `MessageCreateParams`. Use the one from `Anthropic.Models.Beta.Messages` when you call `client.Beta.Messages.Create`.